**Q: What's Stripe hoping to do with AI agents beyond writing code?**

The goal is reliability. Anthropic's customer case study on Stripe says the company maintains 5.5 nines of reliability, and Scott MacVicar, who leads its developer infrastructure team, sees AI agents as the path to even higher standards. His argument is about response time: "If we rely on a human doing something, those are measured in minutes. If we have an agent doing it, we can measure that in seconds." At the time of the case study, the team was exploring Claude's agent SDK (software development kit) to build specialized tools for incident detection and resolution. Downtime at Stripe directly affects customers' revenue, so minutes saved on response have real value.